While building an HTTP client wrapper for her team's tooling, Adaeze has to declare which headers a call for Claude artifact details accepts and which of them may be left off. Her wrapper rejects any request that lacks a header marked as mandatory, so she wants the declarations right.

For the Claude API compliance endpoint `GET /v1/compliance/apps/artifacts/{artifact_version_id}`, which returns metadata for an artifact version, two headers are defined. `anthropic-version` is a string. `x-api-key` is also a string, but it is optional, so her wrapper should not insist on it.

A request without `x-api-key` can look like this, with the compliance API key sent as a Bearer token:

```bash
curl https://api.anthropic.com/v1/compliance/apps/artifacts/$ARTIFACT_VERSION_ID \
    -H 'anthropic-version: 2026-10-21' \
    -H "Authorization: Bearer $ANTHROPIC_COMPLIANCE_API_KEY"
```